A marketing-content platform is adding a page where each client can view Enterprise Frontier Safeguards (EFS) Safety Cases that concern them. The developer's prototype passes each case through unchanged whenever it names the client's user profile. In testing, one case displays messages that belong to a different agency.

A Safety Case that names one customer's user profile can list other customers' messages too. Before showing it to that customer, the platform must keep only the messages it sent with that customer's user profile.

The platform's own log of message IDs makes this possible, because looking up a message ID there identifies the message's customer. The developer adds a step that checks every listed message against the log and drops any that the platform didn't send to Claude with the viewing client's profile.